At a veterinary clinic, an assistant on the Claude API does two jobs: it drafts aftercare tips for pet owners, and it books appointments through a tool. Now and then a request hangs, and the developer wants to fire off a duplicate whenever that happens and use the quicker result.

This technique is a hedged request. When a chosen deadline passes, the application starts a second attempt and keeps whichever of the two finishes first. Each task that reaches the deadline pays for that second attempt, less if the slower one is cancelled.

Hedging must be limited to operations that are safe to run twice. Drafting tips qualifies, because the spare draft is simply discarded. Booking does not: both attempts might run the tool, reserving two slots for one dog. The developer should hedge the drafting path only.